A grant-writing helper for nonprofits lets an agent draft budgets and cover letters in its workspace. The TypeScript front end should then show "files from this run." The developer never had to set an opt-in header for creating agents or starting runs, so she assumes the file listing needs none either.

This call is the exception. Her runs are sessions of Claude Managed Agents, which is in beta, and the Anthropic TypeScript SDK sets `managed-agents-2026-04-01` automatically on namespaces such as `client.beta.sessions`. It does not add the header on `client.beta.files`. Narrowing `files.list` to one session with the `scope_id` filter requires that header, so she passes it in `betas`:

```typescript
client.beta.files.list({
  scope_id: session.id,
  betas: ["managed-agents-2026-04-01"],
})
```

The Files API itself is out of beta, and calls without the `scope_id` filter need no beta header.